Halfway through a sprint, a developer at a car rental company finds that his tool can look up everything about Claude's Slack setup and alter none of it. He suspects his request bodies and starts rewriting them. The `403` response points elsewhere:

```text
changes through the Claude Tag API are not enabled for this organization
```

In the Claude Tag API, a beta limited to Claude Enterprise organizations, this message carries the code `claude_tag_writes_not_enabled`. It describes the organization: the company can only read through this API. That makes it different from `api_key_scope_missing`, another `403` code, which describes a key that lacks a scope such as `write:claude_tag`.

His next step is to ask the company's Anthropic account team what the organization can change. In the meantime, the read requests in his tool remain usable.